A memo-style final-answer instruction makes an agent run much more expensive. In Anthropic's 20-issue triage job on Claude Sonnet 5 with prompt caching on, the memo variant asked for six headed sections: problem summary, evidence, duplicate check, recommended label, next steps, and confidence. It used six times the output tokens of the two-line answer format. Its cost was 2.8 times that of the one-line answer format, based on the mean of three runs per instruction.